Code that ended its Claude API requests with a prefilled assistant message needs another approach on Claude Mythos Preview and on Claude 4.6 and later models, where the conversation must end with a user message. Drop the prefill and write instructions in the system prompt, set `output_config.format`, or use structured outputs if the chosen model supports them.